No yellow level is defined for repeat purchase rate: a decline of more than 10% against the prior period is red, and a steady or improving rate is green. Disputes and chargebacks use all three colors, turning red when they exceed 1% of transactions, yellow between 0.5% and 1%, and green below 0.5%. These adjustable defaults belong to the customer sentiment view of the growth-pulse skill, which Anthropic includes in its small-business plugin.